`sudo systemctl daemon-reload` has to run before the restart when you edit the systemd service file itself for Claude Code's self-hosted Agent Proxy on a VM.

```
sudo systemctl daemon-reload
```

A proxy in Kubernetes follows a different procedure for a setting change. Edit the `env` field of the pod spec, roll out the changed pod spec, and wait for the rollout.